The plugin-dev hook-development skill, which covers building hooks for Claude Code plugins, points to three reference files for detailed patterns and advanced techniques. `references/patterns.md` holds common hook patterns, described as "8+ proven patterns". `references/migration.md` covers migrating from basic to advanced hooks. `references/advanced.md` covers advanced use cases and techniques.